**Q: My Python prototype leans on Claude's tool runner. What happens to that part when I rewrite the service in Rust?**

You replace it with a manual loop. The Rust SDK has no tool runner, so there is no runner object to iterate over and no counterpart to Python's `runner.until_done()`.

The tool runner is a beta helper that runs tools when Claude calls them, handles the request/response cycle and manages conversation state. In Rust, your code takes over the handling of tool calls, tool results and the conversation: it sends the request, runs the tools Claude asks for, returns the results and repeats until Claude replies without a tool use. The runner is available in the Python, TypeScript, C#, Go, Java, PHP and Ruby SDKs.